One progress bar serves two kinds of streamed content in a car-rental assistant built on Claude Opus 5.6. It moves steadily while the JSON quote comes in, but it sometimes sits still and then jumps to full when Claude calls the reservation function.

The two halves of structured outputs on the Claude API stream in different ways. JSON outputs, configured with `output_config.format`, are delivered one key and value at a time. Inputs to a strict tool, meaning one marked `strict: true`, may come parameter by parameter or in a single piece when the call ends.

The interface should handle both patterns, for example by showing a plain "reserving" state for tool calls. Avoid hard-coding piece sizes, since they might change. When a request uses both features, check each block's type (`tool_use` or `text`), and read the stop reason in `message_delta` before using the output.